`claude plugin update` is the terminal command that brings a stale Claude Code plugin up to date when the desktop app keeps showing an old version. This applies to a plugin installed from a marketplace that isn't on your claude.ai account. Open a terminal in the session's folder, install Claude Code if the machine has no `claude` command, and use `claude plugin list` to find the plugin's name and scopes. Run the update once for each scope, then start a new session in the desktop app to load the new version.

```shell
claude plugin update formatter@my-marketplace --scope project
```